A wholesale florist reorders stock through a supplier's website and an old desktop ordering program, neither of which offers an API. The florist's Python developer wants Claude to operate them and wonders whether that means leaving Python or building everything alone.

Claude Platform has two tools that match these jobs: the browser use tool and the computer use tool. Both can be run with the Anthropic Python SDK, through the SDK toolsets, so the project can stay in Python with the `anthropic` package. The setup steps are in Anthropic's guide "Browser and computer use with the SDK toolsets."

For tools that are the developer's own Python functions, such as a stock-level check, the same SDK offers the `@beta_tool` decorator and the beta tool runner, `client.beta.messages.tool_runner(...)`.